**I'm building a tool to create, edit and remove Zoom Phone auto receptionists. Which OAuth scopes line up with those operations?**

Five granular scopes cover the basic operations, as mapped in the Zoom plugin's scopes reference in `anthropics/knowledge-work-plugins`. Adding an auto receptionist uses `phone:write:auto_receptionist`, and updating one uses `phone:update:auto_receptionist`. Fetching a single one uses `phone:read:auto_receptionist`, while listing them uses `phone:read:list_auto_receptionists`. The delete endpoint is named "Delete a non-primary auto receptionist" and uses `phone:delete:auto_receptionist`.

None of these is listed in bare form. Each carries an `:admin` or `:master` suffix, so the actual strings look like `phone:write:auto_receptionist:admin` or `phone:read:list_auto_receptionists:master`.